**How long a Bash command may run**

A background shell command in the TypeScript Agent SDK, started with `run_in_background` on Claude Code v2.1.285 or later, gets 1800000 ms if no limit is given and can ask for up to 7200000 ms unless the cap has been raised. A foreground command has a lower default ceiling of 600000 ms, and a larger request is clamped:

```typescript
// Foreground: 900000 is clamped to 600000 under the default cap
const input: BashInput = { command: "npm test", timeout: 900000 };
```

Both limits apply to one field, `timeout`, in the `Bash` tool's `BashInput`.